Amazon Bedrock, Amazon Bedrock (bedrock-runtime), Claude Models on Google Cloud (Google managed) and Microsoft Foundry support Claude's search results feature through the Messages API, for all models. The feature consists of `search_result` content blocks, which let Claude cite text that you provide. For these four platforms, the Messages API is the only API listed for search results, and Managed Agents has no availability entry.